`hz-iwsdk-webxr` is the agent skill in the Claude marketplace's Meta VR plugin that builds WebXR experiences for Meta VR and Horizon OS. It does so using the Immersive Web SDK, abbreviated IWSDK. The skill covers ECS architecture, Three.js integration and spatial UI. It is meant for use when creating web-based VR/MR apps for Quest Browser.